**What level does a model start at if my cap is lower than what Anthropic recommends for it?**

It starts at the cap. In Claude Desktop on third-party (3P), each model normally begins at Anthropic's recommended effort level, meaning the amount of thinking Claude puts into each response. The `maxEffort` field on a model's `inferenceModels` entry sets the highest level offered for that model. When the recommended level is above that cap, the cap becomes the starting level.

```json
{
  "inferenceModels": [
    { "name": "claude-sonnet-5", "maxEffort": "low" }
  ]
}
```

Where `maxEffort` sets the starting level, the **Effort** control marks it **Default** instead of **Recommended**. Before Claude Desktop 19.28495.1, the mark is always **Default**.